For a wine education app, a developer wrote a regular expression that cuts tasting essays and regional guides into sentences, numbers them, and asks Claude to refer to the numbers. The splitter needs constant patching.

Citations on the Claude API make most of that code unnecessary, because chunking, the division of a document into citable pieces, follows from the document type. Plain text, such as the essays, is split into sentences automatically. With a PDF guide, the API first extracts the text and then splits it into sentences too. Both can be sent whole in a `document` block with `"citations": {"enabled": true}`.

Custom content is the exception: it gets no additional chunking. Each text block the developer provides remains one chunk, the smallest unit Claude can cite. That suits the app's food pairing lists, where the developer wants to set the boundaries.